**`count_tokens`: arguments and result**

`count_tokens` is a method on `client.messages` in the Anthropic Python SDK. Given a `model`, the `messages` and the `system` prompt of a planned Claude API request, it measures the request in tokens ahead of sending. The number comes back in the `input_tokens` field of the result.

```python
count_response = client.messages.count_tokens(
    model="claude-opus-5-6",
    messages=messages,
    system=system
)
print(count_response.input_tokens)
```